# How to request a large table from Claude Fable 5.1 at `xhigh` effort

1. **Try `high` first.** It is the recommended starting effort for Claude Fable 5.1 and the simplest setting for a long deliverable produced in one request. Use `xhigh` or `max` only where you have measured better results.

2. **Know the cost of moving up.** At `xhigh`, and more so at `max`, Claude Fable 5.1 can think longer before replying. It might draft much of the table in its thinking and write it out again, adding delay and output tokens.

3. **Size `max_tokens` for two things.** Thinking and reply share the limit, so a value fitted to the table alone risks a cut-off response.

4. **End the user message with Anthropic's note,** replacing its `[max_tokens]` placeholder with the request's real value. Here the value is 64,000:

```text
Everything produced in one reply, including any reasoning or drafting done before the reply, counts toward a single limit of about 64,000 tokens. If that limit is reached before the reply is finished, the person receives a cut-off response and has to start over. Composing an entire output or deliverable in full as reasoning and then again as a reply would double the length of the turn without improving the result, so don't do that.

Instead, when the person has asked for a long or effort-intensive deliverable such as a multi-section document, a large table or dataset, or a complete code file, spend extra effort on understanding the request, checking the inputs the answer depends on, settling the structure and other difficult decisions, and otherwise using the reasoning space to reason and the output space to write an output. Usually it is not needed to draft an output multiple times.
```

The note makes thinking much shorter on prose and code requests. For a table, it steers reasoning toward checking inputs and settling the structure, and leaves the rows for the reply.